To authenticate a command-line lookup of a spend limit increase request in the Claude API, put the API key after the word `Bearer` in an `Authorization` header. Add the request's ID to the end of the URL, and the optional `anthropic-version` header alongside:

```bash
curl https://api.anthropic.com/v1/organizations/spend_limit_increase_requests/$SPEND_LIMIT_INCREASE_REQUEST_ID \
    -H 'anthropic-version: 2026-10-21' \
    -H "Authorization: Bearer $ANTHROPIC_API_KEY"
```

This curl command calls the beta endpoint named Get Spend Limit Increase Request.